**`DOCUMENT_CONTEXT_PROMPT` and `CHUNK_CONTEXT_PROMPT`**

These two Python string templates form the contextualization prompt in the Claude Cookbook contextual retrieval guide (September 13, 2024). `DOCUMENT_CONTEXT_PROMPT` wraps the full document in `<document>` tags. `CHUNK_CONTEXT_PROMPT` follows it, introduces the chunk inside `<chunk>` tags, and asks Claude for a short context that improves search retrieval of that chunk, with no other text in the answer.

```python
DOCUMENT_CONTEXT_PROMPT = """
<document>
{doc_content}
</document>
"""

CHUNK_CONTEXT_PROMPT = """
Here is the chunk we want to situate within the whole document
<chunk>
{chunk_content}
</chunk>
Please give a short succinct context to situate this chunk within the overall document for the purposes of improving search retrieval of the chunk.
Answer only with the succinct context and nothing else.
"""
```